**Which webhook event fires when a customer unlinks my app?**

None does. With Linked billing, the Claude API beta for billing your app's usage to a customer's Claude organization, Anthropic doesn't notify you when a customer unlinks: there is no webhook event and no email to you. The unlink email goes to the customer's own Admin and Billing members.

Your app has to check for itself whether customers are still linked, so decide how often it should do that. Without such a check, your first sign may be a refusal, since requests billed to an unlinked customer typically start failing with `user_profile_billing_not_authorized` within about 10 seconds.